**Q: Units and limits for `duration` in the computer use toolset? I assumed milliseconds with no cap.**

It's seconds, with a maximum of 300. Two members of `computer_toolset_20260801` use it. `hold_key` keeps the key or combination named in `text` pressed for that long. `wait` takes only `duration` and pauses before the next action, for example while an application loads. This call from Claude means a ten-second pause:

```json
{
  "type": "tool_use",
  "id": "toolu_...",
  "name": "wait",
  "toolset_name": "computer",
  "input": { "duration": 10 }
}
```

A handler that treated the value as milliseconds would resume almost at once, before the application was ready. For `hold_key`, the same mistake would release the key far too early.